When a developer needs a newest-first record of organization-wide events on Claude, one Compliance API endpoint supplies it. The record spans authentication events, chats, files, projects, administrative actions, and platform activity, with older entries following newer ones. This endpoint is called the Activity Feed, and a client reads it by sending a `GET` request to `https://api.anthropic.com/v1/compliance/activities`.